**Claude Code 2.1.327: long replies on unrecognized models**

Claude Code 2.1.327 (November 17, 2026) improved how long replies are handled on unrecognized models. With that release, a reply that was cut off at 32,000 output tokens continued, and the continuation had a limit of 128,000. The improvement was stated for unrecognized models specifically, and the two numbers to remember are 32,000 for the cut and 128,000 for the limit that follows it.